**Avoiding double counts for credential changes**

A report that tallies Claude Tag Bundle changes can count one action twice. Changing a credential's hosts, adding a credential or deleting one puts both a credential event and a rule event in the Activity Feed. The rule side is named `ccr_agent_proxy_rule_created` for additions, `ccr_agent_proxy_rule_deleted` for deletions, and `ccr_agent_proxy_rule_updated` for changed hosts or paths. Domain entries use the same three names when added, deleted or changed. The Claude Tag API is in beta and limited to Claude Enterprise organizations.